A Claude Pro, Max, or Ultra subscription purchased directly from Anthropic, meaning not through a mobile app, is canceled automatically when the personal account migrates to a Team or Enterprise organization. The subscriber gets a prorated refund covering the unused time. Anthropic issues it about 24 hours after the plan is canceled, and the bank may need several more business days before it shows on a statement.